Lena raises money for a regional arts nonprofit and has the names of several corporate giving managers, but no way to reach them. She would like their work emails, and for two of them she would prefer to call. Before asking, she wonders whether phone numbers cost anything extra.

The Apollo.io connector for Claude enriches people, meaning it adds missing details to a person's record. Its Claude marketplace listing says it enriches people with work emails and, where available, phone numbers. Two conditions matter for Lena. A phone number comes back only where one is available, so some people may have none. And the listing states plainly: "Revealing phone numbers uses additional credits." She can request work emails for everyone and reveal phone numbers only for the two managers she plans to call.